The organization default model in Claude Enterprise is the model new conversations start with, and admins set it at Organization settings > Models. "Anthropic recommended" updates automatically as new models ship; currently it is Sonnet in chat and the unified Claude experience, and Opus in Claude Code and Claude Cowork. "Choose your own" holds a specific model as the default until an admin changes it, which helps standardize on a known model for consumption predictability.